# Worked example: taking Support tools away from one Slack channel

A Claude Enterprise organization uses the Claude Tag API (beta) to manage a Bundle named Support tools. A Bundle is a named set of access, such as connectors, repositories and plugins, with optional instructions for Claude. The team behind one Slack channel has changed roles, and the admin wants Claude to stop using the Bundle there.

**Step 1: look up where the Bundle is attached.** Each attachment is a Bundle target with its own `btgt_` ID. The lookup supplies that ID and also reveals other attachments. Here the admin finds two: one on the channel and one on the channel's workspace.

**Step 2: delete the channel's target.** The request needs the target's ID and the Bundle's `capp_` ID, plus an Enterprise Admin API key with `write:claude_tag`. In Python:

```python
client = anthropic.Anthropic()

deleted_target = client.beta.organization.claude_tag.bundles.targets.delete(
    "btgt_011CZkZpBv9yQd6wKhAr8MnU1CZkZwPd5fSj8tMxUr3ZcH",
    bundle_id="capp_011CZkZjLP1cWxj5EtMmdgbq",
)
```

**Step 3: read the confirmation.**

```json
{
  "type": "bundle_target_deleted",
  "bundle_target_id": "btgt_011CZkZpBv9yQd6wKhAr8MnU1CZkZwPd5fSj8tMxUr3ZcH",
  "id": "btgt_011CZkZpBv9yQd6wKhAr8MnU1CZkZwPd5fSj8tMxUr3ZcH"
}
```

**Step 4: work out what changed.** The call removed one attachment and nothing more. Because the workspace attachment remains, Claude still has Support tools in this channel. Ending that access means detaching the workspace target too, which affects the rest of the workspace.

Claude Tag informs the sessions already running in the channel that their access changed. Those sessions might nonetheless hold on to the Bundle's plugins and instructions, so the admin doesn't assume that they have dropped either.